The `capabilities.async_tools.supported` field in the Models API tells code on the Claude API whether a given model supports async tools, the Messages API feature for reporting a slow tool call as running and sending its result later. Only select models have the feature, so the field is useful ahead of time: look the model up, read the value, and then decide whether the Messages API request should use the wait tool and `status: "running"` results.